After a migration from Claude Sonnet 5.5 to Claude Sonnet 5.6, the same Claude API request can run one effort level lower even though only the model changed. The cause is the per-model default for `effort`. Sonnet 5.5, whose levels were recalibrated, uses `high` when the request is silent, whereas Sonnet 5.6 uses `medium`. No such drop happens between Claude Opus 5.5 and Claude Opus 5.6, since `medium` is the default on both.